**One key for tag reports across all our subsidiaries?**

*Our company's Claude organizations sit under a single parent. I'm not grouping by tag, only filtering on one, so I expect the parent's key to be fine.*

Filtering is affected just as grouping is. When a Usage and Cost Analytics API request uses a parent organization's key and either groups or filters by project tag, the API answers with a `400` error. The fix is to switch keys: send the request with each child organization's own Analytics API key instead. For three subsidiaries, that means running the tag-filtered report with three different keys, one per child organization. Reports by project and project tag are in beta and use the beta header `analytics-usage-cost-2026-08-24`.